# How to select a Claude Fable model in Claude Code

Claude Fable models are the most capable models in Claude Code and are suited to tasks larger than a single sitting. No Fable model is the account-type default on any plan or provider, so you select one explicitly.

**1. Check the version requirement.** Fable 5.2 requires Claude Code v2.1.321 or later, and Fable 5.1 requires v2.1.257 or later. Run `claude update` to upgrade.

**2. For Fable 5.2, use the `fable` alias.** Run `/model fable` in a session, or launch with:

```bash
claude --model fable
```

Claude apps gateway sessions are the exception. There the alias gives Fable 5, so run `/model claude-fable-5-2` instead.

**3. For Fable 5.1 or Fable 5, use the model ID.** On the Anthropic API, run `/model claude-fable-5-1` or `/model claude-fable-5`, or launch with:

```bash
claude --model claude-fable-5-1
```

On other providers, use that provider's model ID or pin it with the `ANTHROPIC_DEFAULT_FABLE_MODEL` environment variable.

**4. Set a goal** to keep Fable working toward an outcome.

**If the `/model` picker doesn't offer Fable.** On the Anthropic API, a Fable model shows in the picker unless `availableModels` or organization model restrictions exclude it. A grayed-out row means that your organization can't use Fable at all, for example under zero data retention. The row remains in the picker with a note that explains why.